**Keeping a prep sheet current with intent signals**

Recent intent signals and contact changes help a sales call prep sheet in Claude Cowork reflect what is happening now. The tool that surfaces them is Apollo, an optional connector in this workflow. Salesforce and Google Drive are the other two tools to connect. Each tool that Claude should use gets its own connector, and the user decides the permissions and access.